A colleague who only needs the playground in a team's production workspace, but who creates API keys and calls the Claude API in a testing workspace, can be given both levels of access on Claude Platform. Permissions attach to the member within each workspace, so they need not match. Playground-only access corresponds to the Workspace User role, and key management together with API use corresponds to the Workspace Developer role.